Bundling by role keeps each user's active set of Agent Skills focused. A role-based bundle should hold only the Skills relevant to that role's daily workflows. An engineering bundle might cover code review, deployment workflows and incident response. A finance bundle might cover report generation, data validation and audit preparation. For a sales team, the examples are CRM operations, pipeline reporting and proposal generation.